Priya runs a small bakery and has two Claude accounts. Her plan is to grab a handle on whichever account is open, move it to the other one later, and rename it if the shop rebrands.

Claude usernames, which are in beta on Ultra plans, don't allow either step. A username is a unique public @name, and each Claude account can have one. It is tied to the account it was chosen on, and after it is chosen she can't change it, transfer it, or sell it. Priya should sign in at claude.ai to the account she wants to keep the name on, confirm the email shown during profile creation, and pick a name that will last.

Holding the username doesn't verify her identity or give her ownership of it. Anthropic may change, remove, or reassign it.